The chief operating officer of a furniture retailer likes the idea of an AI assistant for shoppers but has a small technology staff. She wonders whether outside firms can help her company adopt Anthropic's starter materials instead of leaving it all to her engineers.

When Anthropic launched its blueprint for building commerce agents on Claude, it said companies can also work with its solutions and ecosystem partners. It named Accenture, Mastercard and Visa as examples. According to Anthropic, these partners are working with it to enable clients and merchant communities to leverage the blueprints, which include reference implementations of a shopping agent for customers and a merchant agent for store staff.

Her retailer can build on the code directly or work with a partner such as one of those three.